The `expansion-update` skill of Anthropic's employment-legal plugin, found in the claude-for-legal repository, does more than record status changes when it applies a user's updates to an international expansion tracker file. For every item that has just been marked `done`, Claude is told to check whether its completion unblocks other items. Any items freed in this way are flagged as now actionable.